**The `scheduled_callbacks` paths of a Zoom Contact Center queue**

`/contact_center/queues/{queueId}/scheduled_callbacks/` is the prefix for three Zoom Contact Center API operations. The `events` subpath schedules a callback on the queue, `supportive_slots` lists the queue's scheduled-callback availability, and `attendees/{attendeeId}` deletes an attendee from a scheduled callback event. Each subpath uses a different HTTP method.

```
POST   /contact_center/queues/{queueId}/scheduled_callbacks/events
GET    /contact_center/queues/{queueId}/scheduled_callbacks/supportive_slots
DELETE /contact_center/queues/{queueId}/scheduled_callbacks/attendees/{attendeeId}
```